# Design note: handling oversized and blank input in Claude Code automation

Automation built on Claude Code has to account for text that is too long and for text with nothing visible in it.

## Too long: the 4,000,000-character limit

Skills, commands, prompt hooks, and agent hooks are subject to a size limit. Any message containing `more than 4,000,000 characters` reports that one of them didn't run.

*Decision 1: pass paths for long text.* Large material goes in a file, and the skill or command receives the path. A user who has already pasted long text as arguments should save it to a file and run `/clear` before passing the path, since the pasted text otherwise remains in the conversation.

*Decision 2: use command hooks for blocking.* A `PreToolUse` prompt or agent hook that exceeds the limit doesn't run, and a tool call that Claude makes directly then isn't blocked. Command hooks have no such limit, so a check affected by it belongs in a command hook.

## Blank: whitespace-only prompts

The API rejects messages with no visible text, so in non-interactive mode Claude Code refuses a prompt made entirely of spaces, tabs, or newlines. The outcome depends on the entry point.

| Entry point | Outcome |
| :- | :- |
| Prompt argument or piped stdin for `claude -p` | `claude` exits with `Error: Input contained only whitespace. Provide a prompt with text through stdin or as a prompt argument when using --print` |
| Message to a running `--input-format stream-json` or Agent SDK session | The turn ends without a model call, and the session stays usable |

In the second case, `Blank prompt — the message was only whitespace, so nothing was sent to the model.` arrives both as an informational message and as the turn's result text.

*Decision 3: validate first.* Scripts confirm that a prompt's variable or file isn't empty before calling Claude Code.